A team on Claude Platform on AWS that opens AWS Cost Explorer sees its Claude spend rolled up into an aggregate of Claude Consumption Units (CCUs), the marketplace billing unit. Seeing what makes up that spend as it happens takes a different tool. Start in the AWS Console, which is the access path, and from there open the place that holds the real-time breakdown: the Claude Console.